**Q: My understanding is that the alerts from Anthropic's Enterprise Frontier Safeguards leave out the actual inputs and outputs. Correct? And how would my team receive them?**

Correct. The alerts are called Safety Cases, and they do not include inputs and outputs. In Enterprise Frontier Safeguards (EFS), automated safety monitoring looks for patterns of misuse across many requests, and when it finds a risk it creates a Safety Case for the customer to review. Your team has two ways to read these cases: from your cloud storage or through an API. Safety Cases can also be integrated with security information and event management systems.